**Briefing: why Figma chose Claude**

**Company.** Figma runs a collaborative platform for design and development, on which teams take digital products from first concepts to shipped experiences. Anthropic's case study lists it as a large software company in North America and a user of the Claude Platform. Claude powers Figma Make, Figma's product for generating interactive prototypes and apps.

**Requirements.** When Figma evaluated AI models, it wanted one that could generate high-quality code and also understand design intent and aesthetics.

**Evaluation.** Alex Mullans, a product manager at Figma, said the company regularly evaluates various models. His assessment was that Claude "consistently delivers the right combination of speed, accuracy, and understanding user intent."

**Aesthetics.** An engineer for Figma Make addressed the design side. Before Anthropic, the engineer said, AI models were intelligent but lacked taste and character, and a design requested from them would come out rather flat. The engineer said that after Anthropic arrived, "we have both intelligent models and models with taste."

**Reported results.** The case study listed four key results with Claude:

1. Designers, developers and product managers create working prototypes or apps in minutes without writing code.
2. Teams explore more design and product ideas by automating time-consuming tasks.
3. Non-designers can visualize ideas, which brings more people into the design process.
4. Claude Sonnet consistently delivered on code quality, design intent and speed.

The fourth result names the Sonnet line without a version number, and Mullans and the engineer spoke of Claude and Anthropic generally.